**Customer links that all broke on the same morning**

Sales staff at a solar installer, which uses a Claude Team plan, had sent customers links to savings calculators built in Claude. On Monday customers began reporting that none of them opened, except one.

An owner had turned off External sharing. On Team and Enterprise plans, that setting governs Claude artifacts shared with "Anyone with the link." While it's off, those links stop working, and they work again once it's turned back on. The exception is an artifact that an owner has allowed individually, which accounts for the calculator that still opens.

The sales team should ask an Owner or Primary Owner either to turn External sharing on again or to allow the specific artifacts customers need. Control runs in the other direction as well: owners can remove outside access to individual artifacts.